Rather than reusing the existing Secret, a Helm install of a Claude Enterprise MCP tunnel puts the correct tunnel's connect token in a fresh one with a timestamp in its name. Write down the old Secret's name first, and replace `mcp-tunnel` below if the install is named differently.

```bash
(
  printf 'Connect token: '; read -rs TOKEN; echo
  [ -n "$TOKEN" ] && printf %s "$TOKEN" |
    kubectl -n mcp-tunnel create secret generic "tunnel-connect-$(date +%Y%m%d%H%M)" \
      --from-file=connect-token=/dev/stdin
)
```

The value that held the old name, and now receives the printed new one, is `tunnel.connectTokenSecret`. This domain or ID correction covers research preview tunnels only from release 3.0.0.